A machine running CUDA 12.1 on which scvi-tools sees no GPU because of a version mismatch needs a PyTorch build for that CUDA version. The scvi-tools skill in Anthropic's bio-research plugin gives the reinstall command in its troubleshooting guide: `pip install torch --index-url https://download.pytorch.org/whl/cu121`. For CUDA 11.8 the command is the same except that the index URL ends in `cu118`:

```bash
pip install torch --index-url https://download.pytorch.org/whl/cu118
```